**Showing a user what a Managed Agents agent said**

Displaying the agent's words from a Claude Managed Agents session takes two filters in Python. The inner one walks `event.content` and keeps blocks with `block.type == "text"`, reading `block.text` from each. The outer one selects which streamed events to open at all: those whose `event.type` equals `"agent.message"`. The stream itself comes from the SDK's beta sessions API.

```python
parts = []
with client.beta.sessions.events.stream(session_id=session.id) as stream:
    for event in stream:
        if event.type == "agent.message":
            parts.extend(b.text for b in event.content if b.type == "text")
```